**Getting repository instructions into a thread from the start**

Instructions about one repository, such as its build commands, reach each cloud thread of a Claude Code project at startup when the repository is part of the project and the instructions sit at its root. Don't expect path-specific rules to be present at that moment, since they aren't loaded when the thread begins. The root locations read from all project repositories are `CLAUDE.md`, `.claude/CLAUDE.md`, and `.claude/rules/`. Projects are a public beta feature of Pro, Max, Ultra, Team, and Enterprise plans.